**`open failed: administratively prohibited` while forwarding a dev server port**

You may see `open failed: administratively prohibited` after running a command such as `ssh -N -L 3000:localhost:3000 devbox` to reach a dev server on the remote machine that Claude Desktop connects to over SSH. The fix is a request to whoever administers that machine: they need to turn on `AllowTcpForwarding` in `sshd_config`.

A separate matter is a remote machine that you can only reach by specifying an SSH port or a key. In that case the forwarding command takes the port through `-p` and the key through `-i`.